**Q: What does sec-default do once it suspects a user plugin changed a permission verdict?**

Claude Code's sec-default mod runs the `tool.check` dispatch once more with the user tier, where a person's plugins sit, left out:

```js
next.to(e, "append")
```

The two runs differ by the user tier alone, so if they differ and the chain's answer is not the stricter, the user tier rewrote it. The second run's deny or ask is then returned whole, with the engine's reason. The exception is the plain prompt, an ask that names nothing and that no host answers. A stricter answer from the person's plugin, such as a deny over an ask, stands. The refusal enters the conversation as a tool result, a row a person's plugin may still reword at `session.append`.